**Checking compatibility before calling Claude from C#**

A developer deciding whether a C# project can use Anthropic's official library for the Claude API needs one number: 2.0. The minimum is .NET Standard 2.0, and newer versions also meet it. That baseline applies to the Anthropic SDK for C#, the library published on NuGet as `Anthropic` and official since version 10.